**I've never set up a GitHub Action for a plugin marketplace before. What does a basic workflow for scan-plugins look like?**

The README for scan-plugins in anthropics/claude-plugins-community gives an example file, `.github/workflows/scan-plugins.yml`. It fires on `pull_request` events that touch `.claude-plugin/**`, runs on `ubuntu-latest`, and checks out the repository with `actions/checkout@v4` and `fetch-depth: 0`. The job grants `contents: read` and `id-token: write`, and the second permission is needed only if you authenticate through Workload Identity Federation (WIF) instead of an API key.

```yaml
name: Scan Plugins
on:
  pull_request:
    paths:
      - '.claude-plugin/**'

jobs:
  scan:
    runs-on: ubuntu-latest
    permissions:
      contents: read
      id-token: write   # only needed for the WIF auth path
    steps:
      - uses: actions/checkout@v4
        with:
          fetch-depth: 0
      - uses: anthropics/claude-plugins-community/.github/actions/scan-plugins@<PINNED-SHA>
        with:
          anthropic-api-key: ${{ secrets.ANTHROPIC_API_KEY }}
```